A web page that an agent fetches could trigger any number of denied connections, so in openshell-policy those denials, and the drafts OpenShell makes, are not treated as requests. What does get a Claude Managed Agents session stopped automatically is repeatedly asking for refused access (`max_rejections`, reset by the last resume) or a request the Claude reviewer calls suspicious, whether rejected or escalated. Stops arriving in the middle of a pass are honoured immediately, because one is looked for ahead of each decision. The mechanism, which reuses the ordinary stop code, is the circuit breaker in `grow`.